**Server-side fallback is unavailable for `claude-haiku-5-5`**

Server-side fallback is the Claude API feature, set through the `fallbacks` request field, that lets another model take over a declined request. Claude Haiku 5.5 doesn't have it, because its set of permitted fallback models is empty. The two forms of the field fail differently. With `fallbacks: "default"`, a request that Claude Haiku 5.5 declines stays declined. With an explicit list of models in `fallbacks`, the API returns a 400 error.